A finance analyst hears that her company's engineers have found a way to send much smaller requests to Claude. She opens next quarter's forecast and wonders whether to lower the line for token usage.

She should leave it unchanged. The engineers have adopted message threads, which Anthropic released in public beta for the Messages API on November 2, 2026. After the first request, the agent sends only the new messages and the ID of the previous response, so each request is smaller. Anthropic states that Claude still reads the full conversation on every turn, and so token usage stays the same. What the feature reduces is latency, specifically time to first token, the wait before Claude starts responding. Standard Claude token rates apply, so the smaller requests give her no reason to cut the estimate.